Zoom OAuth error 4735 carries the text "Invalid refresh token". According to the OAuth token lifecycle guide in the partner-built Zoom plugin for Claude, it means the refresh token has either expired or been rotated. A refresh token is what lets an app obtain new access tokens without asking the user to authorize again, and rotation refers to Zoom returning a new refresh token on each refresh, which invalidates the old one. The guide's action for 4735 is that the user must re-authorize.